**`type` and `account_id` in an S3 registration**

`type` and `account_id` are the first two `provider_config` fields to verify before registering an Amazon S3 bucket through the Claude Admin API. The registration creates an External Storage, Anthropic's record of the bucket, for Enterprise Frontier Safeguards (EFS, beta) customer-owned storage. For S3, `type` is `aws`. The `account_id` is the 12-digit ID of the AWS account that owns the bucket, sent as a string.

```json
"provider_config": {
  "type": "aws",
  "account_id": "111122223333",
  "bucket_name": "acme-claude-retention",
  "region": "us-east-1"
}
```